Next week Amara, a consultant, will talk with warehouse supervisors about a new inventory screen. She has a long list of questions and a prototype, but no order for the conversation and no sense of timing.

The user-research skill in the Design plugin from Anthropic's knowledge-work-plugins repository structures an interview guide in five timed parts:

1. **Warm-up** (5 min): build rapport and explain the session.
2. **Context** (10 min): understand the participant's current workflow.
3. **Deep dive** (20 min): explore the specific topic.
4. **Reaction** (10 min): show concepts or prototypes.
5. **Wrap-up** (5 min): ask whether anything was missed and thank the participant.

The parts add up to 50 minutes, with the deep dive taking the largest share. Amara puts her questions about how supervisors work today under Context and her inventory questions under Deep dive. Her prototype waits until Reaction, the fourth part.